Finishing an admin session in Claude Platform's `ant` CLI means restoring two things. The environment variables changed only in the shell used, so closing it is enough; to keep it open, unset `ANTHROPIC_AUTH_TOKEN` and restore `ANTHROPIC_API_KEY` if needed. The active profile must also be reset. With another profile available, reactivate whichever was active before, for instance:

```bash
ant profile activate default
```

Without one, server-side token revocation and removal of all profiles and credentials come from `ant auth logout --all`.